To have sessions in Claude Desktop on third-party (3P) start in a single geography, give the default model as the provider's complete ID, for example `eu.anthropic.claude-sonnet-5`. The short form `claude-sonnet-5` doesn't pin a geography, because it also matches provider IDs for the same model that add a date or a prefix, including the `global.` prefix. This matching rule belongs to `defaultModel`, the key available from version 20.24353.0 for picking the default model while the `inferenceModels` list stays unset.